**`background` in a Claude Agent SDK `AgentDefinition`**

The optional boolean `background`, when `true`, runs the subagent as a non-blocking background task on invocation and keeps it in the background. It is the definition-level control over waiting. The opposite request is made in the prompt: telling Claude something like "run the test-runner agent and wait for it" asks it to wait for the subagent.

```typescript
"security-scanner": {
  description: "Scans code for security issues.",
  prompt: "You are a security specialist.",
  background: true
}
```